**Why an external key's provider fields stop being changeable**

Data encrypted under a Claude API external key depends on that key's config for later decryption. For this reason the KMS provider fields should be treated as fixed from the moment a single workspace references the config. The config itself lives at the organization level, and Workspaces attach to it. In the beta API, this organization-scoped config is the `BetaExternalKey` object.